A build failure on `new AnthropicClient { ExtraHeaders = ... }` means that custom headers were set in a place the Claude C# SDK doesn't accept. The fix is to move the header dictionary into the client's options. For a copy of an existing client, use `WithOptions`; for a new client, pass the constructor a `ClientOptions` with `ExtraHeaders` filled in.

```csharp
// New client
AnthropicClient client = new(new ClientOptions
{
    ExtraHeaders = new Dictionary<string, string> { ["anthropic-workspace-id"] = "wrkspc_..." },
});

// Copy of an existing client
var otherWorkspace = client.WithOptions(options => options with
{
    ExtraHeaders = new Dictionary<string, string> { ["anthropic-workspace-id"] = "wrkspc_other" },
});
```